# Handover letter: looking after long-lived sessions

Dear colleague,

You are taking over the sessions we run on Claude Managed Agents (beta). Here is what each administrative action does, judged by the events that follow it.

When you update a session, expect the change to apply on the next turn, not in the middle of the current one. If at least one field changed, `session.updated` arrives with just those fields.

For spending, read `session.usage`. It is a snapshot of the session's cumulative usage totals and tracked list cost, and it includes the budget for sessions that have one. A budget's amount is in cents, so "500" is $5.

When you send `user.interrupt`, the agent stops while running, but any workflow run is not ended by it. Leave a run's threads alone, because the server archives them itself. You can recognize them from `session.thread_created`, where `workflow_run_id` is the run's ID. Other threads have `null` there.

Archiving a session produces `session.status_terminated`, the same event that an unrecoverable error produces, so don't file every one as a failure. The thread version, `session.thread_status_terminated`, means no more input is accepted. You will see it after archiving, after an unrecoverable error, and when an advisor thread's consultation ends.

Deletion is the step that removes a transcript. Sessions are stateful, and transcripts persist until someone deletes them. `session.deleted` is the final event a session emits, and it ends any active event stream. Note also that Managed Agents is not eligible for zero data retention (ZDR), apart from self-hosted Managed Agents under Legacy ZDR.

With best wishes for the rotation.